Max- or Ultra-tier limits are what Anthropic tells organizations to expect their heavy individual users of Claude Science to need. The reason is token consumption: it is routine for scientists to have several long agentic analyses running in parallel, and the heavy users among them consume at about the rate seen with heavy Claude Code use. To track how much has been consumed, a user opens Settings → Usage within the Claude Science application.